The code-review skill in Anthropic's Engineering plugin (anthropics/knowledge-work-plugins) sets a markdown template for its report. Beneath a heading with the pull request title or file name come five parts: Summary, Critical Issues, Suggestions, What Looks Good and Verdict. Critical issues carry a severity, and suggestions carry a category.

```markdown
## Code Review: [PR title or file]

### Summary
[1-2 sentence overview of the changes and overall quality]

### Critical Issues
| # | File | Line | Issue | Severity |
|---|---|---|---|---|
| 1 | [file] | [line] | [description] | 🔴 Critical |

### Suggestions
| # | File | Line | Suggestion | Category |
|---|---|---|---|---|
| 1 | [file] | [line] | [description] | Performance |

### What Looks Good
- [Positive observations]

### Verdict
[Approve / Request Changes / Needs Discussion]
```